**If a team's own AWS account denies access to a model, I assume the Claude apps gateway just returns that error to the developer?**

Not necessarily. When the team's upstream rejects the requested model with a `403` of the kind that fails over, the Claude apps gateway moves on. It tries the next upstream, in `gateway.yaml` order, that is open to that team's developers and serves the model. For example, with `bedrock-payments` restricted by `groups: [payments-eng]` and an unrestricted `bedrock-shared` listed after it, a payments developer's denied request goes to `bedrock-shared` if it serves that model. Upstreams whose `groups` lists don't include the developer stay out of reach during failover. Per-team routing with `groups` needs Claude Code v2.1.314 or later on every replica.